**Is the monitoring tool connected to this Slack channel?**

Someone about to ask Claude to watch dashboards may not know whether the channel is connected to Datadog, Sentry, PagerDuty or another monitoring tool. Claude Tag can answer that itself. A missing connection, including the Monitoring connection required for reading dashboards and alert state, is something an admin can add. To find out what the channel has, post this message in it:

```text
@Claude what can you access from this channel?
```